**Support ticket: "My agents vanished after we switched to single sign-on"**

*Report.* An engineer on a self-hosted Claude Managed Agents server built several agents last month. Today she called the server with a token from the company's identity provider, and those agents were missing from her list. Requesting one by ID behaved as though the ID had never existed.

*Background.* Until single sign-on was enabled, the server accepted only its default credential, one shared key called the server API key. Single sign-on added a second way in: each person or service can present a token from an OpenID Connect (OIDC) provider, and the server derives a role from the token's groups. The shared key still works, as an administrator credential.

*Diagnosis.* This is the intended behavior. The engineer's role is `developer`. Callers with `developer` or `user` see and change only the agents, skills, sessions, vaults, and memory stores that they created themselves. Her old agents were made with the server API key before single sign-on was on, so they count as someone else's. Resources like that are left out of lists, and a lookup by ID returns the same answer as an unknown ID.

*Who can reach them.* The `admin` role and the server API key see and change all such resources. A `developer` or `user` colleague cannot help, because neither role can share a resource with another caller or a group.

*Second check.* The company uses Microsoft Entra ID, which issues a different `sub` for the same person in each client application. With the default setting, the server would record her as several creators. We confirmed that the issuer entry under `auth.issuers` in the settings file contains this line:

```yaml
subject_claim: oid
```